The `assets/` directory of the clinical-trial-protocol-skill, in Anthropic's anthropics/life-sciences repository, holds the skill's clinical protocol templates. Any `.md` file placed there counts as a template. A template serves as a reference for how a protocol is structured and as guidance on its content. According to the skill's SKILL.md, the system detects whichever templates are available automatically and uses them dynamically.